# Briefing: the audit justification document

**What it is.** The Prior Authorization Review skill in the anthropics/healthcare repository produces draft recommendations on prior authorization requests for payer staff. Step 5b of its Intake & Assessment subskill generates a detailed, human-readable Markdown report for regulatory compliance and review. The file is saved as `outputs/audit_justification.md`, and its footer carries a timestamp and the system version.

**What must come first.** A disclaimer header is required at the very top:

```
⚠️ AI-ASSISTED DRAFT - REVIEW REQUIRED
Coverage policies reflect Medicare LCDs/NCDs only. If this review is for a
commercial or Medicare Advantage plan, payer-specific policies were not applied.
All decisions require human clinical review before finalization.
```

LCDs and NCDs are the Medicare coverage policies the skill searches.

**What follows.** Eight numbered sections come after the header:

1. Executive Summary
2. Medical Necessity Assessment
3. Criterion-by-Criterion Evaluation
4. Validation Checks
5. Decision Rationale
6. Documentation Gaps, if there are any, each with a criticality level and its impact on the assessment
7. Audit Trail
8. Regulatory Compliance

**What the last two sections hold.** The Audit Trail names every MCP connector and data source consulted. It records three review timestamps, covering when the request was received, when the assessment was completed and the total review time, and three quality metrics: clinical extraction confidence, overall assessment confidence and average criteria evaluation confidence. Regulatory Compliance contains a Decision Policy Matrix checklist. For DENY decisions, where applicable, it also gives information about the appeals process.